On a commuter train, a data engineer works against a remote machine from the Code tab in Claude Desktop. Tunnels cut his connection, so he copies every message before sending it in case it vanishes. After lunch breaks he also finds a "Lost connection" card on sessions that turn out to be fine.

Updating to Claude Desktop v1.37937.0 or later is the fix. That release, dated 2026-08-25, improved how SSH sessions in Code handle interruptions. Messages sent while the host is reconnecting are delivered once it is back, so his copying habit is unnecessary. An upload of Claude Code to the host rides out a brief network pause. Idle sessions stopped showing the false "Lost connection" card. A reconnect also stopped reporting lost output, except when the output truly could not be recovered.